Google Calendar, Gmail and Google Drive are included servers in Anthropic's sales plugin, from the knowledge-work-plugins GitHub repository. The three are listed in the plugin's `.mcp.json`, the file that pre-configures its MCP servers (connectors), but they are listed there without a URL. Users connect them in Claude's connector settings.